**`WebSearch` input in the Python Agent SDK**

`WebSearch` is the built-in search tool in the Claude Agent SDK for Python. Its input consists of a `query` string and two optional domain filters, each a list of strings:

```python
{
    "query": str,  # The search query to use
    "allowed_domains": list[str] | None,  # Only include results from these domains
    "blocked_domains": list[str] | None,  # Never include results from these domains
}
```

With `allowed_domains`, results come only from the listed domains. With `blocked_domains`, results from the listed domains are never included.